Structured output from a Model Context Protocol (MCP) tool arrives in the `structuredContent` field of a `CallToolResult`, and a server can describe its shape in the tool's definition. The 2026-07-28 schema accepts any valid JSON Schema 2020-12 for that purpose: `get_weather_data` can use an object with `temperature`, `conditions` and `humidity`, while `list_users` can use `"type": "array"` with an object schema under `items`. Only `inputSchema` is bound to a root `type: "object"`. The optional `Tool` field that carries this output description is `outputSchema`.